**Q: I'm new to this, but a report from QuickBooks data says my gross margin is exactly 100%. That has to be an error rather than good news, doesn't it?**

Yes, and Anthropic's Small Business plugin treats it that way. Its QuickBooks report traps file gives skills a sanity check to run before publishing any margin figure. Either of two signs means the profit-and-loss summary trap fired: a gross margin of exactly 100%, or a business showing zero expenses against real revenue.

The trap is that the P&L response's summary shows `totalExpenses: 0` and `grossProfitMargin: 100` even though its rows hold the real expenses. When either sign appears, the skill is to recompute the figure from the rows rather than report it.